Middle removal and reinsertion of thinking blocks both invalidate other blocks under the Claude API's preserved thinking. Take blocks 1 to 5 in order. Deleting block 3 while keeping the rest invalidates 4 and 5, every block after the gap. In a second case, block 1 is left out, blocks 6 and 7 are produced during its absence, and block 1 is then restored: 6 and 7 become invalid. Removal from the start, from the end, or of all blocks is allowed.